**Worked Example: Reading the Airwallex Plugin's Tools Against a Purchase Order**

A bookkeeper has a PO (purchase order) from a new customer and wants an invoice for it. The Airwallex plugin, listed in the Claude marketplace on claude.com under the tagline "Manage global finances," names this case directly. Its listing says that it brings Airwallex's global financial capabilities to Claude and that users can orchestrate account actions in plain language, including setting up invoices from a PO. The same sentence mentions onboarding suppliers from invoices and checking current cash position across currencies.

The bookkeeper can compare the job with the listed tool names. The order below is one illustrative reading of those names and is not a sequence that Airwallex prescribes.

1. **The customer.** `create_billing_customer` is the name that matches adding a new customer for billing.
2. **The goods and their prices.** `create_billing_product` and `create_billing_price` correspond to what the PO orders and what it costs.
3. **The invoice.** `create_billing_invoice` matches starting the invoice itself.
4. **The line items.** A line item is a single entry on an invoice. The plugin lists `add_billing_invoice_line_items`, `list_billing_invoice_line_items` and `delete_billing_invoice_line_items`, which by name cover adding entries, viewing them and removing them.
5. **The last step.** `finalize_billing_invoice` completes the set of five invoice tools.

Three other billing creation tools are listed for the Airwallex plugin but do not figure in this one-off invoice: `create_billing_coupon`, `create_billing_meter` and `create_billing_subscription`.